"Roughly cost neutral overall" was Anthropic's finding, published December 14, 2026, from testing automatic selection among Claude Haiku 5.5, Sonnet 5.5, and Opus 5.5. The outcome differed from one organization to another, and a slightly higher bill was the tendency where a smaller model such as Haiku or Sonnet had been the earlier default. The feature tested was the model router for Claude Enterprise, called Auto.